Prompt cache reads on the Claude API, meaning input tokens served from a stored prefix, do not count toward input-token rate limits on most models. Haiku 3.5 is the documented exception. Because of this, keeping cache entries alive across gaps in traffic has two benefits on those models: it cuts cost, and it can raise the effective throughput available under the limit.